**Reading an agent definition line by line (Claude Managed Agents)**

The JSON below is a request body for `POST /v1/agents`, the endpoint that stores an agent: the versioned configuration that Managed Agents sessions reference by ID.

```json
{
  "name": "Release notes writer",
  "model": {"id": "claude-opus-5-6", "effort": "high"},
  "system": "Write release notes from merged changes. Keep each entry to one sentence.",
  "description": "Drafts release notes for the mobile app."
}
```

*The outer braces.* Every field sits at the top level. The API is flat, so nothing is nested inside an `agent:{}` object.

*`name`.* This human-readable string is one of only two required fields.

*`model`.* Here is the second required field. Deleting the two lines that follow it would still leave a complete definition. The object form appears because the author wanted an effort level; besides `id`, the object may carry `speed`, `effort` and `inference_geo`, all optional. With none of those needed, the plain string `"claude-opus-5-6"` is accepted instead.

*`system`.* The system prompt goes in this optional string.

*`description`.* A separate optional string says what the agent is. The prompt does not belong here; it belongs in `system`.

*What the author left out.* Three optional arrays could join these fields at the same level. `tools` lists the agent toolset, MCP toolsets and custom tools. `mcp_servers` holds the connections to MCP servers. `skills` holds skill references and accepts no more than 500 of them.